**Q: How do I filter cloud sessions and chats down to the Claude in Chrome ones? And can I dedupe them?**

My Compliance API export has chats and Cowork cloud sessions that seem to overlap, so I'd like to drop one copy.

**A:** You can't filter that way. No field on a remote session or a chat identifies it as a conversation from the Claude in Chrome browser extension. To cover the extension, retrieve every remote session whose `product_surface` is `cowork_remote`, and retrieve all chats. Only its local sessions, which ran on the user's machine, carry the `claude_in_chrome` value.

Don't dedupe either. A chat can continue in a remote session, and each can hold content that the other lacks. Discarding one as a duplicate can lose part of the conversation.